# Pull request description: support Chat and Cowork unified in the usage exporter

**Summary.** Our exporter for the Claude Enterprise Analytics API knows only the `chat` and `cowork` product values. Chat and Cowork unified brings Cowork's features into claude.ai chat, and most of its activity is reported under a third value, `chat_cowork_unified`. This change reads it.

**Changes**

1. *Product filter.* Cost and usage reports that filter by product drop unified usage unless it is requested. The query becomes:

   ```
   products[]=chat&products[]=cowork&products[]=chat_cowork_unified
   ```

2. *New object.* We now parse `chat_cowork_unified_metrics` in user activity and in skill, connector, and plugin usage.

3. *Summary fields.* We store `chat_cowork_unified_daily_active_user_count`, `chat_cowork_unified_weekly_active_user_count`, and `chat_cowork_unified_monthly_active_user_count` from activity summaries.

4. *Optional parsing.* Deployments that do not offer Chat and Cowork unified omit its fields entirely, so these are the only product fields treated as optional. Every other per-product object, such as Office Agent or Cowork metrics, is on every record, and it holds zero counts instead of being `null` when the product is unused.

5. *Project-filtered activity.* Each day's project activity is reported once. If the user sent a chat message in Chat and Cowork unified that day, all of it is in `chat_cowork_unified_metrics.chat`. Otherwise it is in `chat_metrics`. The exporter reads both.

**Expected effect on charts.** Chat and Cowork lines fall for users who adopt the unified product, because their usage moves to the unified figures. Days before each user started stay under chat or Cowork. Organization-wide total token usage, total cost, and overall active user counts are unaffected by the move, so reviewers can use them as a check.